A crash-report triage bot for a mobile app marks a batch as closed the moment it sees an error message about that batch, then declares the whole job complete too early. In Claude Managed Agents (beta), a `workflow_run.error` event does not mean that a dynamic workflow run (a multi-piece job started by the agent) is over. The loop that follows runs therefore has no branch removing a run on that event. A run leaves the set of open run IDs on `workflow_run.status_ended` and nothing else, and the same event says how it ended through `event.result.type`. In Python:

```python
case "workflow_run.status_ended":
    open_runs.discard(event.workflow_run_id)
    print(f"Run {event.workflow_run_id} ended: {event.result.type}")
```

The fix for the bot is to delete its error-based removal. The run then stays in `open_runs` from `workflow_run.created` until its ending event, and an `end_turn` idle in between is not mistaken for completion.